**Annotated log of a hypothetical cost search**

The entries below follow an imagined support-ticket app built on Claude, where an eval guides the hunt for lower cost at equal-or-better quality. "Incumbent" means the best configuration so far, and the "noise band" is the eval's run-to-run variation.

*Entry 1: model×effort walk.* Several cells (model and effort pairings) have been probed. None of the cells left unprobed projects a cost under the incumbent's, and the extension trigger, which would prolong the walk, has stayed quiet.
Note: both exit conditions hold, so the walk is over and the incumbent cell is the answer. Had either condition failed, the walk would not have ended here.

*Entry 2: prompt round 1.* A "verify twice" instruction was removed. The variant beats the incumbent beyond the noise band and becomes the new incumbent.
Note: this is where gains are expected. Prompt wins arrive in rounds 1-2.

*Entry 3: prompt round 2.* The opener was reworded. The difference falls inside the noise band.
Note: this is one miss, and a single miss does not end prompt work.

*Entry 4: prompt round 3.* Another rewrite, again inside the band.
Note: two variants in a row have now failed to clear the noise band, which is the signal to stop editing the prompt. The cap of about 3-4 rounds per model was close in any case.

*Entry 5: joint confirm.* The final run of the chosen configuration passes its gates.
Note: a passing confirm means ship, and the search closes.